`lib/managed-agents/session-list-adapter.ts` implements the sidebar of Anthropic's assistant-ui Managed Agents quickstart. It is an assistant-ui `RemoteThreadListAdapter` built over the session listing call:

```
client.beta.sessions.list()
```

The results are filtered by a `metadata` tag, so only sessions that this quickstart created appear. A thread's id and its session's id are the same string. The sidebar's dropdown offers archive and delete, which map onto `sessions.archive()` and `sessions.delete()`.